Halfway through the month, the finance partner for an online bicycle retailer asks why one Google Ads campaign has nearly spent its allowance while another has barely touched its own. The paid search specialist must explain the spending and say whether money should move.

In the Google Ads Optimizer plugin by Automations.app, found in the Claude marketplace, the skill for this is `google-ads-budget-bidding`. It reviews five things in Google Ads: budget pacing, impression share, bid strategies, target CPA or target ROAS (cost per acquisition, return on ad spend), and reallocation options.

Budget pacing addresses how fast each campaign is spending, and reallocation options address whether funds could shift between them. The listing describes the skill's job as reviewing these areas. Like the rest of the plugin, it works from exports or authorized read-only reports, so the specialist would provide data in one of those forms.